**Q: We'd like a Claude artifact where our team drops in product photos and PDF spec sheets. Is uploading possible, and how big can things get?**

A Claude artifact can include a control for uploading files such as images, PDFs, or spreadsheets saved as CSV. Uploading is open to the artifact's owner and to people in your organization who can edit it.

Each file can be up to 20 MB, except SVG images, which are capped at 2 MB. One artifact can hold up to 5000 files and 1 GB in total. Artifact storage is available on Pro, Max, Ultra, Team, and Enterprise plans, on Claude on the web and Claude Desktop. Legacy artifacts, made in a chat before September 16, 2026, store text only and don't accept files.